**Handoffs between agents and people on monday.com**

monday.com's agent-first platform, rebuilt around Claude, is organized around collaboration between humans and AI agents. Several of the arrangements described in a claude.com article from August 2026 show where work passes between the two.

In software work, the Claude Coding integration begins with people: a team connects Claude in the monday dashboard, plans, and assigns tasks to agents. Execution by Claude Managed Agents takes place in the customer's own environment. The ticket then receives the results and updates, and only after that does the task move on, either to the next agent or to a human reviewer.

Hiring shows a different pattern. monday mapped four HR agents to cover the path "from job post to hire." A Resume Screener scores applications, surfaces top candidates, and sends rejections. An Interview Scheduler takes care of scheduling and confirmations, and a Feedback Manager automatically collects structured feedback from interviewers. The Hiring Coordinator's job is to keep all stakeholders updated so that a human is always in the loop.

The article's marketing example places people at both ends of a chain of agents, all inside one board item. A marketer and content lead supply the input, which a Strategist Agent built with monday Agents turns into a structured brief. A Landing Page Builder, on Claude Managed Agents in the company's own environment, generates a new variant of an existing landing page. A Brand Reviewer, also a Claude Managed Agent, checks it against brand guidelines and legal standards and flags whatever needs human attention. The last call, publish or refine, belongs to the marketing manager.

Agents can also be shared among people. Bring Your Own Agent (BYOA) allows Claude Managed Agents to join monday, where one person's agent can become a teammate that everyone on the team can mention and assign work to.